**Where explanatory text lives in a Java tool**

A tool needs a sentence saying what it does and a phrase explaining each argument. With the beta tool runner in the Claude Java SDK, which calls tools automatically during a conversation, that text sits on the input class, the class whose public fields are the tool's parameters. An explanation of a single argument, such as the temperature unit, is attached to its field through `@JsonPropertyDescription`. The summary of the tool as a whole is written above the class in `@JsonClassDescription`.

```java
@JsonClassDescription("Get the current weather in a given location")
static class GetWeather {
    @JsonPropertyDescription("Temperature unit, either 'celsius' or 'fahrenheit'")
    public String unit;
}
```